**`subject_prefix` without a trailing `*`**

`subject_prefix`, written as a complete `system:serviceaccount:<namespace>:<name>` string with no `*` at the end, pins a Workload Identity Federation (WIF) rule to one Kubernetes namespace and one service account name. The field is matched against the `sub` claim of the pod's projected token during the exchange for a Claude API access token. For a service account called `report-builder` in a namespace called `batch`, the pinned rule looks like this:

```json
"match": {
  "subject_prefix": "system:serviceaccount:batch:report-builder",
  "audience": "https://api.anthropic.com"
}
```